**One of our real MCP servers has an address outside the private ranges. How wide should the exception be so the tunnel proxy on Claude Platform can reach it?**

As narrow as you can make it. In MCP tunnels on Claude Platform (research preview), the proxy dials only RFC1918 private addresses by default, as protection against SSRF. Once you've confirmed the address is legitimate, find the smallest CIDR that covers it and add that to `upstream.allowed_ips` in the proxy config. Setting that list replaces the private-range default, so also include the private ranges your other upstream servers use. Stay away from `0.0.0.0/0` anywhere except local testing, because that entry disables SSRF protection entirely.